GFP, CRISPR and AlphaFold are "the famous ones" among the game-changing technologies listed in the Optimization Function Selection skill of Anthropic's bio-research plugin. Game-changing there means scoring high on both axes of the Technology Development framework: how widely a tool is used and how critical it is for the application. The skill adds three more technologies to the same group, namely lentiviral delivery, cell sorting and massively parallel sequencing.